**Q: Do I have to try each registration method by trial and error, or can my MCP client tell ahead of time what an authorization server accepts?**

Guessing is unnecessary, because the authorization server's OAuth Authorization Server Metadata carries the answer. Under the MCP authorization specification, version 2026-07-28, two properties matter. A server that accepts Client ID Metadata Documents (HTTPS URLs used as client IDs) advertises it like this:

```json
{
  "client_id_metadata_document_supported": true
}
```

Support for Dynamic Client Registration, which is deprecated as of 2026-07-28, is indicated by `registration_endpoint`. MCP clients SHOULD check for the metadata document capability and MAY fall back to Dynamic Client Registration or pre-registration if it is unavailable.